**Before and after: moving a screenshot pipeline from Claude Opus 4.6 to Claude Opus 5.5 (Python)**

A desktop agent drives a 2560x1600 screen through Claude's computer use tool. Changing models changes how far its screenshots must shrink.

**Before.** Claude Opus 4.6 predates Claude Opus 4.7, so it takes images up to 1,568 pixels on the long edge and about 1.15 megapixels overall. The agent computed its scale like this:

```python
import math

long_edge = max(screen_width, screen_height)
total_pixels = screen_width * screen_height
scale = min(1.0, 1568 / long_edge, math.sqrt(1_150_000 / total_pixels))
```

The pixel-total term wins at about 0.53, which gives a 1356x847 capture.

**After.** On the Claude API, Claude Opus 5.5 accepts only `computer_toolset_20260801`. All models that support this toolset share the tier of Claude Opus 4.7 and later: 2,576 pixels on the long edge and 4,784 visual tokens, about 3.75 megapixels. Visual tokens are counted as `⌈width / 28⌉ × ⌈height / 28⌉`, and this count, not a pixel total, is the figure to size against. The full screen passes the long-edge test but costs 92 × 58 = 5,336 tokens, which is too many. A scale of 0.9 yields 2304x1440, or 83 × 52 = 4,316 tokens, which fits.

**Who resizes.** The application does. The toolset has no display dimensions to set, and the API does not downscale: an oversized screenshot or zoom image in a `tool_result` is rejected with a validation error.

**What carries over.** Capture at `int(screen_width * scale)` by `int(screen_height * scale)`, store `scale`, and click at `x / scale`, `y / scale`. Claude's coordinates refer to pixels in the full-display screenshot it received, so at 0.9 a click at (900, 450) lands on screen at (1000, 500). With the toolset, the resize and this division are all the handling needed.